**Q: Does the age of our Google Cloud organization really matter for Enterprise Frontier Safeguards storage? Ours dates from late 2024.**

It matters because of a default. Google Cloud organizations created on or after May 3, 2024 start with domain-restricted sharing turned on, and yours falls in that group. Domain-restricted sharing permits IAM grants only to members of your own organization.

The setup file for customer-owned storage in Enterprise Frontier Safeguards (EFS, in beta) grants bucket access to Anthropic's accounts, which aren't members. While the restriction is on, those grants can't be made until you allow the required accounts in your policy. Skip that step and the apply stops with an error such as "One or more users named in the policy do not belong to a permitted customer."